**Verification that defaults to "refuted"**

An uncertain verdict counts against the result in Anthropic's orchestration-mode example for the Claude API, a Python SDK program that fans tasks out to `claude-opus-5-6` subagents and then checks their work. Each checking subagent is instructed to attack the result: run bash commands to rebuild the claims instead of trusting them, and search for contradicting evidence. It must finish by calling the custom tool `report_findings` with a summary of the form `refuted: <why>` or `confirmed: <why>`, naming the file:line or command output that settled the question. These instructions come from the helper `verify_prompt_for`, and part of its text reads:

```python
"Adversarially verify the subagent result below: try to REFUTE it. Re-derive the "
"claims yourself with bash rather than trusting the result, and look for evidence "
"that contradicts them. Default to refuted if uncertain. Call report_findings with "
```